Status `429` from the Admin API signals that the rate limit was exceeded. The limit is 100 requests per minute per organization, and Admin API requests share it. Calls to the `desktop_config` endpoint, which reads and replaces the Claude Desktop Enterprise Admin Console configuration, draw on this same allowance as the organization's other Admin API requests. The response includes a `retry-after` header giving the number of seconds to wait.